An integration engineer at a logistics firm has been asked to connect her company's internal tooling to the things Anthropic asks her organization to look at. Before writing any code, she wants a map: where do the endpoints live, and what kinds of objects will she handle?

The beta Compliance API on the Claude platform groups its Review endpoints under one path prefix, `/v1/compliance/review`. Three resources sit beneath it: review cases at `/cases`, review notices at `/notices`, and review items at `/items`.

```
GET  /v1/compliance/review/cases
GET  /v1/compliance/review/cases/{case_id}
POST /v1/compliance/review/cases/{case_id}/respond
GET  /v1/compliance/review/notices
GET  /v1/compliance/review/notices/{notice_id}
GET  /v1/compliance/review/items/{item_id}
```

Cases can be listed, read and answered. Notices, which come from Anthropic, can be listed and read. An item is a message that Anthropic flagged for the organization to review, and it is fetched by its ID.